Jonas is adding an agent to a TypeScript tool for his web agency. He wants the session's identifier as soon as the run begins, and he needs to spot the message that closes it.

With the TypeScript Claude Agent SDK, he iterates over `query()` using `for await`. The system message with subtype `"init"` exposes `session_id` as a direct field, and the final result has type `"result"`:

```typescript
import { query } from "@anthropic-ai/claude-agent-sdk";

let sessionId: string | undefined;

try {
  for await (const message of query({
    prompt: "Find and fix the bug causing test failures in the auth module",
    options: { maxTurns: 30 }
  })) {
    if (message.type === "system" && message.subtype === "init") {
      sessionId = message.session_id;
    }
    if (message.type === "result") {
      console.log(`Cost: $${message.total_cost_usd.toFixed(4)}`);
    }
  }
} catch (error) {
  console.log(`Session ended with an error: ${error}`);
}
```

The saved `sessionId` lets Jonas resume the session later. The try block is needed because a single-shot `query()` throws after yielding an error result.